An administrator trimming a firewall allowlist for a third-party (3P) Claude Desktop deployment can delete two telemetry hosts that the app stopped contacting as of 2.110.0. Leaving them allowed does no harm, so removal is optional. The hosts are `a-api.anthropic.com` and `a-cdn.anthropic.com`, and v2.16120.0, released on 2026-09-29, took them out of the nonessential telemetry part of the network requirements list.